# Gateway model names and model discovery in Claude Code

An LLM gateway often serves models under its own names, and Claude Code meets those names in two ways.

The first is model discovery. When `ANTHROPIC_BASE_URL` points at a gateway that speaks the Anthropic Messages format, Claude Code can call the gateway's `/v1/models` endpoint as it starts and list the results in the `/model` picker. The feature is opt-in:

```bash
export CLAUDE_CODE_ENABLE_GATEWAY_MODEL_DISCOVERY=1
```

A developer can set the variable personally, or an organization can deliver it through managed settings. It defaults to off because many users may sit behind a gateway with a single shared API key, and discovery would then reveal to each of them every model the key can reach. Discovery does not run when any `CLAUDE_CODE_USE_*` provider variable is set. Discovered models can also stay out of sight on purpose: when a user or administrator sets `replaceBuiltInOptions` in a `modelPicker` lineup, Claude Code hides them from the picker.

The second is auto mode, whose server-side checks review the actions Claude takes. A problem arises when a gateway or Microsoft Foundry model name includes the ID of a model older than the one actually served. On Claude Code versions before v2.1.347, such a name can make the checks fail in two situations: tool calls that a hook modified, and work returned by a subagent. Version v2.1.347 is not the remedy, since it can fail behind some gateways. Teams that use names like this should run Claude Code v2.1.348 or later.